**Accounting for a surprise in written tokens**

A news-summary bot on the Claude API caches its prompt, runs a web search, and reports cache-written tokens that its own breakpoints do not explain. No bug is implied. Requests that already use prompt caching receive an automatic write, lasting 5 minutes, right after the results of server tools like web search. The total in `cache_creation_input_tokens` is itemized by lifetime as `ephemeral_5m_input_tokens` and `ephemeral_1h_input_tokens`, and both of those fields live in `usage.cache_creation`.